**Client input requests that new MCP implementations should avoid**

A developer starting a new Model Context Protocol (MCP) client or server should leave out two kinds of request for client input, because protocol version `2026-07-28` marks them as deprecated. They reach the client through `InputRequiredResult`, the same reply type that a server uses for elicitation, so seeing that result type does not tell them apart from it. The two deprecated features are sampling and roots.